Every time a new client signs on, an agency operations lead builds the same structure in Confluence by hand: a container for the client's material, a structured table for deliverables, and a sidebar entry pointing to an outside link. He wants a script to do it. The confluence plugin's API reference in Anthropic's claude-tag-plugins repository lists a Confluence Cloud v2 create endpoint for each piece.

- A folder is created with `POST /api/v2/folders`.
- A Confluence database is created with `POST /api/v2/databases`, body `{"spaceId","title","parentId"}`.
- A Smart Link (embed) in the content tree is created with `POST /api/v2/embeds`, body `{"spaceId","title","parentId","embedUrl"}`.

```
POST /api/v2/databases
{"spaceId":"123","title":"Deliverables","parentId":"12345"}
```

The v2 fields `spaceId` and `parentId` must be strings, since a JSON number there returns a `400`. To check or remove what the script made, he calls `GET` or `DELETE` on `/api/v2/databases/{id}` or `/api/v2/folders/{id}`.